**Q: Is a terminal-agent task on a Claude Opus model a matter of cents or of dollars? I'm new to agents and have no intuition yet.**

Dollars, at least on a benchmark like Terminal-Bench 3, a public set of terminal-agent tasks. In Anthropic's August 2026 runs on Claude Managed Agents at `high` effort, Claude Opus 4.7, Claude Opus 4.8, and Claude Opus 5 each spent $8 to $15 USD per task.

Those amounts reflect what a customer would be billed at list prices. Anthropic recomputed them one request at a time from the usage records, applying the 5-minute prompt cache lifetime.

One caveat applies to the oldest of the three: Claude Opus 4.7 hit its output cap and stopped there in 11 attempts out of 148.